A developer at an online bike shop runs a customer-help assistant and keeps a spreadsheet of old system prompts. Before each edit, she pastes in the current wording, afraid that saving a change will overwrite the configuration she had before.

Claude Managed Agents, a beta feature of Claude Platform, handles this differently. An agent is the persistent object that holds the model, system prompt and tools, and it is immutable per version. An update that changes the agent creates a new version and leaves the existing one as it was.

In the Go SDK, she makes the change with `client.Beta.Agents.Update`, and the returned agent carries the new number in its `Version` field. A session can name a specific version through the `OfBetaManagedAgentsAgent` variant of `Agent`, which takes `ID` and `Version`. Go SDK 2.16.0 and earlier call that field `OfBetaManagedAgentsAgents`.